**We just noticed our Claude organization has a different primary owner than it used to. Is there a record of who handed it to whom?**

There is. Query the Claude Compliance API's activity feed for `primary_owner_transferred`, which records that the primary owner role was transferred to another member of the organization:

```
GET /v1/compliance/activities?activity_types[]=primary_owner_transferred
```

Two string fields identify the people involved. `new_owner_id` holds the tagged ID of the member who became the primary owner, while `previous_owner_id` holds the tagged ID of the member who had the role before the transfer. These are IDs rather than names. The record also has an `actor` field, plus an optional `created_at`.